**Q: My starting prompt is modest. Can a Claude turn that gets resumed many times still become more expensive than the prompt size suggests?**

Yes, because the prompt grows. In Resumable Messages (beta), a resuming request continues a paused turn, and the earlier output that the model sees becomes input. That growth can affect the bill in two further ways.

First, the earlier output can trigger long context pricing on some models, so check whether your model has such pricing. Second, if you use prompt caching, the earlier output can leave the last cache write outside the caching lookback window, which causes another cache write. Estimate cost from the prompt plus the accumulated output the model sees, not from the opening prompt alone.